`client.Organization.RBACGroups.New` and `client.Organization.RBACGroups.List` are the Anthropic Go SDK methods that work on an organization's collection of RBAC (role-based access control) groups. `New` creates a group: it takes an `anthropic.OrganizationRBACGroupNewParams` body, sends POST `/v1/organizations/rbac_groups`, and returns `*anthropic.RBACGroup`. `List` takes an `anthropic.OrganizationRBACGroupListParams` query, sends GET `/v1/organizations/rbac_groups`, and returns a `*pagination.PageCursor[anthropic.RBACGroup]`.

```go
client.Organization.RBACGroups.New(ctx context.Context, body anthropic.OrganizationRBACGroupNewParams) (*anthropic.RBACGroup, error)

client.Organization.RBACGroups.List(ctx context.Context, query anthropic.OrganizationRBACGroupListParams) (*pagination.PageCursor[anthropic.RBACGroup], error)
```